Each agent in Claude for Financial Services ships both as a Claude Cowork plugin and as a Claude Managed Agent template, and a contributor adding one supplies both parts. The Managed Agent part goes in `managed-agent-cookbooks/<slug>/`. It must match a plugin directory at `plugins/agent-plugins/<slug>/`, which contains the file `agents/<slug>.md` and the folder `skills/`. These are the contribution rules of Anthropic's anthropics/financial-services repository.